A professor who supervises a law school clinic is comparing Anthropic's legal plugins for his students and wants to see which outside services each one already links to.

The table in CONNECTORS.md, in the anthropics/claude-for-legal repository, lists the connectors (MCP servers linking Claude to outside systems) shipped in each Claude for Legal plugin's default `.mcp.json` file. Three entries bear on his choice:

- **CourtListener** ships with legal-clinic, ip-legal, litigation-legal and law-student.
- **Descrybe** ships with legal-clinic, ip-legal and law-student.
- **Courtroom5** ships with legal-clinic.

The legal-clinic plugin is therefore the one that carries all three. The law-student and ip-legal plugins include CourtListener and Descrybe without Courtroom5, and litigation-legal includes only CourtListener among these. He can verify any of this in the `.mcp.json` of each plugin directory, which is the authoritative list.